A deal team member suspects that rising receivables are adding to cash in a forecast when they should reduce it. The Cash Flow Statement checks in the 3-statement-model skill, from the model-builder plugin in Anthropic's anthropics/financial-services repository, settle the sign: an increase in a working capital asset is a use of cash and is negative. Claude's other checks tie the statement to the rest of the model. Net Income at the top of CFO, the operating section, must match the Income Statement. Non-cash add-backs such as D&A and SBC must tie to their source schedules or statements. CapEx must tie to the PP&E schedule or fixed asset roll-forward. Financing activities must tie to changes in Balance Sheet debt and equity accounts. Ending cash must match Balance Sheet cash, and beginning cash must equal prior-period ending cash.